**How many round trips should I plan for on a very long output?**

*I'm generating book-length text with a modest `max_tokens`. With Resumable Messages, is it always exactly two requests?*

Plan for a loop. A resuming request can pause just as the first one did, so a turn can take several resuming requests when the output is large relative to `max_tokens` or the server timeout. In this beta Claude API feature, each round works the same way: add the newly completed blocks to the ones you already have, and send the new resumption token from the latest response. Continue until `stop_reason` is `end_turn`, which marks the turn as finished.